Supporting a callback that predates one of its parameters is a backwards-compatibility case in which Anthropic's Python SDK may need to read a callable's signature, and `accepts_force_refresh` in `lib/credentials/_cache.py` is the example that CLAUDE.md in anthropics/anthropic-sdk-python gives. Where a type would do, the guide wants the input typed and the code branching on that type. Where the signature really is required, `inspect.signature` is not the tool to call; the helper in `_utils` named `signature_without_evaluating_annotations` is.